**No switch point in the response does not prove the requested model answered**

With Claude API refusal fallbacks (beta), a turn can be served by the fallback model and still show no hand-off in `content`. These are the sticky turns. The dependable place to detect fallback service is `usage.iterations`, which covers them. Hand-off records are written per model that ran and declined in the present turn: the decliner, for instance `claude-fable-5-2`, sits in `from.model`, and its successor, for instance `claude-opus-4-8`, sits in `to.model`. Each record is a content block of type `fallback`.